Support staff have little to go on when a classifier gives scant insight into its decision-making, as is true of many traditional machine learning models. A brief reason for each label helps a team build trust in automated routing and tune it when necessary. Needing such reasons is one indicator for using Claude, which can explain each ticket classification briefly.